A real estate associate has three related subleases loaded as Python strings and wants one overview of all three from Claude. She expected to write a separate loop over files. The meta-summarization example in the Claude Cookbook guide "Summarization with Claude" (August 7, 2024) concatenates the related documents first and treats them as one long text:

```python
text = document1 + document2 + document3
long_summary = summarize_long_document(text)
print(long_summary)
```

Meta-summarization means summarizing chunks separately and then combining their summaries. The guide's function `summarize_long_document(text, max_tokens=8192)` performs both stages. It cuts the concatenated string into chunks (the default `chunk_size` is 2000), summarizes each chunk with `claude-haiku-5-5`, and sends the joined chunk summaries to `claude-sonnet-5-5` for a single overall summary. The same function therefore serves one very long document and a set of related ones.